An application that only prints the messages streamed from a Claude Managed Agents session is incomplete if the agent's tool calls can pause for approval. A paused call waits until the loop streaming the session's events responds to it: with `deny` on an unwatched run, and never with a blanket `allow`. Such pauses come with the `auto` permission policy. PHP code (SDK 1.0.0 or later) selects that policy by building a `BetaManagedAgentsAutoPolicy` with an empty argument list.

```php
use Anthropic\Beta\Agents\BetaManagedAgentsAutoPolicy;

$policy = BetaManagedAgentsAutoPolicy::with();
```